**Q: I've cloned anthropics/healthcare and want to hack on mcp-server-fhir. How do I run it, test it and typecheck it?**

Four commands cover development of mcp-server-fhir:

```sh
bun run dev      # node stdio, straight from src/ — no build

bun install      # devDeps, for the two below
bun test         # unit + security tests
bun run check    # tsc --noEmit typecheck (JSDoc types over .mjs)
```

`bun run dev` starts the node stdio server directly from `src/`, and the server itself needs no install. `bun install` only fetches the devDependencies for testing and typechecking, among them `@medplum/*`, which stands up a fake FHIR server for the HTTP tests. After that, `bun test` runs the unit and security tests, and `bun run check` typechecks the JSDoc types over the `.mjs` files with `tsc --noEmit`.